On his train commute, a paralegal named Kwame reads long explanations from Claude on his iPhone. He prefers letters without serifs on a small screen and wants Claude's answers displayed that way.

In the refreshed look on Claude for iOS, the setting for this is "Response font," which controls the font of Claude's responses. Kwame opens the side menu and taps the gear (or his initials or photo) to reach Settings. He taps "Appearance," then "Response font," and chooses between the two options, "Anthropic Sans" and "Anthropic Serif." For his preference, "Anthropic Sans" is the one to tap.

One exception matters here: he may not see Appearance in Settings at all. In that case "Response font" is on the main Settings list, so he should look for it there.